**How to run several questions against one PDF with the Message Batches API (Python)**

When a Claude Platform workload involves a high volume of PDFs, the Message Batches API accepts many PDF requests in a single call. The same mechanism suits a smaller job: asking different questions about one document. These steps use the Anthropic Python SDK and `claude-opus-5-6`.

1. Read the PDF and encode it to base64 one time. Every entry in the batch can reuse the resulting string.
2. Build one entry per question. An entry has two keys: `custom_id`, a label such as `"my-first-request"`, and `params`, which holds the familiar Messages API fields `model`, `max_tokens` and `messages`.
3. In each entry's user message, put the `document` block first and the `text` block with the question second.
4. Pass the list to `client.messages.batches.create`.

```python
import base64
import anthropic

with open("document.pdf", "rb") as f:
    pdf_data = base64.standard_b64encode(f.read()).decode("utf-8")

questions = {
    "my-first-request": "What are the key findings in this document?",
    "my-second-request": "Extract 5 key insights from this document.",
}

client = anthropic.Anthropic()
message_batch = client.messages.batches.create(
    requests=[
        {
            "custom_id": custom_id,
            "params": {
                "model": "claude-opus-5-6",
                "max_tokens": 1024,
                "messages": [
                    {
                        "role": "user",
                        "content": [
                            {
                                "type": "document",
                                "source": {
                                    "type": "base64",
                                    "media_type": "application/pdf",
                                    "data": pdf_data,
                                },
                            },
                            {"type": "text", "text": question},
                        ],
                    }
                ],
            },
        }
        for custom_id, question in questions.items()
    ]
)

print(message_batch)
```

5. Plan for a wait. Batches run asynchronously, so the call submits the work, and your application then checks progress and retrieves the results after processing has ended.